**People who created an account through our connector using Claude come back to our website a week later. How are they supposed to get in?**

They use a Claude sign-in button on your login page, placed alongside your other login options. Someone who signed up with Claude while adding your connector never set a password with your product, so that button is their way back.

Keep the rest of the login page working too. Some people who add your connector never see the dialog box that offers **Continue with Claude**, and they still need to log in. You should also plan what happens to a person who loses access to Claude. Signing in with Claude is a Beta Service, so its endpoints, parameters and behavior can change.